While reviewing a teammate's pull request, Hannah noticed that the function fetching a Claude Workspace's details sent no version header. She wondered whether to block the merge, since she remembered seeing such a header in other calls.

For the Claude API's Get Workspace endpoint (`GET /v1/organizations/workspaces/{workspace_id}`), the `anthropic-version` header is an optional string, so leaving it out does not omit a required header. Anthropic's reference examples for this endpoint do send it, with the value `2026-10-21`, whether the call goes to the Claude API directly, to Claude Platform on AWS or to Google Cloud (Anthropic managed). Hannah suggests matching those examples:

```bash
curl https://api.anthropic.com/v1/organizations/workspaces/$WORKSPACE_ID \
    -H 'anthropic-version: 2026-10-21' \
    -H "Authorization: Bearer $ANTHROPIC_API_KEY"
```